To begin using Claude with an Outlook inbox and calendar, a new user goes to the Microsoft Marketplace and installs an add-in from there. The add-in is Claude for Outlook. Anthropic points newcomers to the Marketplace in its Claude changelog, while people who already used the add-in in its public beta don't need to do anything now that it is generally available.